**Q: What counts as a "non-essential service" in Claude Desktop on 3P, and can I block those?**

In Claude Desktop on third-party (3P), the deployment that runs against a provider such as Amazon Bedrock or Microsoft Foundry, non-essential services include three kinds of fetches. The first is the icons shown in the UI for connectors and websites. The second is the sandboxed iframe that renders interactive artifact previews. The third is the set of sandboxed iframes that render MCP Apps, the interactive widgets that connectors can display in a conversation.

To block them, set the managed-configuration key `disableNonessentialServices` to `true`. Its default is `false`, so these fetches happen unless you change it. Once it is `true`, the app makes no icon, artifact-preview, or MCP App widget fetches.